`/math-proof:siege` is the multi-agent skill of the math-proof plugin for Claude Code. The session that runs it acts as an orchestrator and does none of the mathematics itself. Its rules tell that session to launch every judge step and every worker as a new subagent through the Agent tool, with `subagent_type` set explicitly on each launch and never omitted. The orchestrator is also told never to reuse, resume or send a message to an earlier subagent, and this holds for the whole run.